Dev, a data analyst, has opened the import screen in Claude's settings with a long list of exported notes from another AI provider on his clipboard. He wonders whether Claude will simply store the list as one large block, and how he can tell what made it in.

To finish a Claude memory import, he pastes the exported text into the text box and clicks "Add to memory." Claude then extracts key information from the text and stores it as individual memory entries. Dev can review those entries in the memory panel.

That review is worth doing. Memory imports are experimental and still in active development, and at this stage Claude may not always successfully incorporate imported memories. If something Dev cares about is absent, he can add it with the "Tell Claude what to change" box or by asking Claude in chat.